`BetaManagedAgentsModel.of(...)` wraps a model ID string when a Claude Managed Agents (beta) agent is defined in the Java SDK. Its result is the argument to `.model(...)` on the `AgentCreateParams` builder, next to `.name(...)`, `.system(...)` for the system prompt and `.addTool(...)` for tools. The finished params go to `client.beta().agents().create`. The agent below uses `claude-opus-5-6` and has both web tools disabled.

```java
var agent = client.beta().agents().create(AgentCreateParams.builder()
    .name("Coding Assistant")
    .model(BetaManagedAgentsModel.of("claude-opus-5-6"))
    .system("You are a helpful coding assistant.")
    .addTool(BetaManagedAgentsAgentToolset20260401Params.builder()
        .addConfig(BetaManagedAgentsWebFetchToolConfigParams.builder().enabled(false).build())
        .addConfig(BetaManagedAgentsWebSearchToolConfigParams.builder().enabled(false).build())
        .build())
    .build());
```